**How to Connect Claude to Optilogic**

Optilogic is a supply chain plugin listed in the Claude Marketplace. These steps cover who it is meant for, what access it needs, and which tools concern accounts and agents.

**1. Check the fit.** The listing names the people it suits best: leaders of S&OP/IBP (sales and operations planning, and integrated business planning), network design teams, transportation teams, supply chain modelers and analysts, and operational planners. It also includes executives who want a straight answer to a "what if" question and do not have modeling expertise.

**2. Have an Optilogic account ready.** An account is required, and it may be either free or paid.

**3. Add the plugin and authorize it.** The listing has an "Add to Claude" button. The user is redirected to Optilogic to sign in and to authorize access. Optilogic's listing states that the user's data and models remain secure and isolated in the user's own account.

**4. Learn the account and team tools.** Four of the plugin's tools fall in this group: `get_account`, `list_teams`, `list_team_members` and `switch_team`.

**5. Learn the agent and artifact tools.** Five tools relate to agents:

- `list_agents`
- `start_agent_session`
- `prompt_agent`
- `get_agent_response`
- `end_agent_session`

Three more relate to artifacts: `list_artifacts`, `read_artifact` and `save_artifacts`.